**hcaptcha.com and *.hcaptcha.com on a restricted network**

`hcaptcha.com` and `*.hcaptcha.com` are the hosts to allow so that the hCaptcha browser check can load during sign-in to Claude Console or claude.ai. Anthropic's inbound IP addresses, the ones your network connects to for these services, don't cover them. If the check is blocked, sign-in can fail, so a network that restricts outgoing traffic should allow the two hCaptcha entries along with the inbound addresses.